After a news-archive tagging job finishes, its developer wants to read the plan that the agent used. In Claude Managed Agents (beta) that plan is a dynamic workflow, and the API never returns it, so she asks the agent. She waits until the work is done and no run is open, meaning each `workflow_run.created` has a matching `workflow_run.status_ended` and the session is idle with `end_turn`. Then she sends this message with the Python SDK:

```python
text = (
    "Print the workflow that you started the run with, word for word, "
    "in one code block. Do not start another run."
)
client.beta.sessions.events.send(
    session.id,
    events=[{"type": "user.message", "content": [{"type": "text", "text": text}]}],
)
```

The message is a paid turn. Its last sentence matters because a new run would have a new workflow, which is not the one she wants to read.